An algebra teacher picks numbers for a table so that the ratios come out unequal. Only after class does he notice that the same numbers show a second pattern he never planned, one that changed how students answered.

Anthropic's k12-check-for-understanding skill expects this, noting that a stem (the question text) usually carries the property it was chosen for and one that wasn't. Gate B, its test that every wrong choice is one a student's reasoning reaches, therefore starts with computation.

The skill tells Claude to compute the stem's actual quantities, meaning the numbers as written and not what was intended. It lists first differences, ratios column by column, totals and plotted coordinates. A few lines of `python3 -c` are suggested because they print the property the author was not looking for. The errors named in the teacher guide are applied to those quantities afterward.